Arbitrary destinations are off limits to an MCP tunnel in its default configuration. In this research preview feature of Claude Platform, the proxy checks the address that an upstream MCP server's hostname resolves to, and dials it only if it falls inside `10.0.0.0/8`, `172.16.0.0/12` or `192.168.0.0/16`. Those three blocks are the RFC1918 private ranges, and the restriction exists for SSRF (server-side request forgery) protection. Any other result shows up in the proxy's logs as `IP validation failed: <ip> is not a private address`. The check is called upstream IP validation.